Omar's logistics dashboard sends shipping reports to Claude Opus 5.5, but the helper that measures request size was copied from an older project and still names a different model. He assumed a document has one fixed size no matter which model reads it.

It doesn't. The number returned by token counting in the Claude API is right only for the model named in the call, because Claude models don't all split text into tokens the same way. The same report can come to a different count on a different model. Each request should be counted with the model that will answer it, and a shared variable in his Python code keeps the two calls aligned:

```python
MODEL = "claude-opus-5-5"

count = client.messages.count_tokens(model=MODEL, messages=messages)
if count.input_tokens <= 200_000:
    response = client.messages.create(
        model=MODEL, max_tokens=4096, messages=messages
    )
```